Which file does this activity refer to? After September 24, 2026, the Activity Feed of the Claude Compliance API no longer answered with a name, whether the record was new or old. The answer took a second step: take the ID on the activity and look it up with a Compliance Access Key that holds the `read:compliance_user_data` scope. Project document names and artifact titles needed the same lookup. The step became necessary because the feed left `filename` and `title` empty, or omitted them, on all file, project document, and artifact activities.